Code quality and a low rate of hallucination were the two reasons a website-generation company gave for keeping Claude instead of adopting another model for design work. "The code quality is up to the mark, very low hallucination—we didn't want to compromise on our solutioning depth by switching to another model," its chief executive said in an Anthropic case study. The speaker was Vishal Virani of Rocket, a company that started on Claude Sonnet 4 and went on to pursue design quality with Claude Sonnet 4.5.